When a running agent turns out to need another file, there is no need to create a new Claude Managed Agents session (beta). Files can be attached after creation through the session resources API. The response supplies a resource ID such as `sesrsc_01ABC...`, and later deletes use that value. In Python, with `file` returned from a Files API upload, the method is `client.beta.sessions.resources.add`:

```python
resource = client.beta.sessions.resources.add(session.id, type="file", file_id=file.id)
```